**We've got company-wide basics plus some extras for engineers. Should I build one complete role per team, or is there a tidier way?**

Layer the roles. Custom roles on Claude Enterprise plans combine additively by design, so a base role can cover common features while additional roles add specific capabilities and admin permissions on top. Suppose an "All Users" group is assigned a "Standard Access" role with web search and memory, and an "Engineering" group is assigned a "Developer" role with Cowork and Claude Code. A member of both groups, with their role set to "Custom," gets all four: web search, memory, Cowork, and Claude Code. Plan the base role carefully, because a role layered on top can't remove a permission the base role grants.